A check on Viktor's shared Linux server shows that the Claude Code file under `/usr/libexec/claude-desktop-ssh` was left writable by other accounts. It is one of the two programs preinstalled for Claude Desktop SSH remote sessions, and he reaches for `chmod`.

Changing the mode isn't enough. After `chown` or `chmod` alone, another account that opened the file for writing while the owner or mode was wrong can still change its contents. For a wrong owner, mode or checksum on either file, Viktor works as root, deletes the file and installs it again. In a folder that only root can write, holding the downloaded `claude` file, with `CODE` set to the Claude Code version:

```bash
P=/usr/libexec/claude-desktop-ssh
install -m 0755 -o root -g root claude "$P/ccd-cli/${CODE:?}"
```

Afterward he repeats the check of owners, modes and checksums, lists what still runs from the folder, and ends programs marked `(deleted)`, which also ends their work.